**Reading our chat transcripts, one agent is breezy, another is stiff, and a third writes like a lawyer. Can Claude help even that out?**

It can, for the conversations it handles. You can instruct Claude to represent your brand's tone and values consistently, while human agents might vary in how they communicate, which is the spread you are seeing in those transcripts. Anthropic counts a consistent brand voice as one of five indicators for automating part of customer support with Claude. To decide what to instruct, try writing out the actual words of an ideal customer conversation, since that gives you a sense of the tone, response length and level of detail you want from Claude.